**I assume the Claude Admin API won't hand me a key's secret when I retrieve the key by ID. Correct?**

Correct. The Retrieve API Key endpoint never returns the key's secret value. It gives you information about one API key in your organization, found by its ID:

```
GET /v1/organizations/api_keys/{api_key_id}
```

Calling it requires an Admin API key, and the endpoint is intended for programmatic key management. If what you want is to view or create your own API keys, go to the API keys page in the Claude Console.